**Troubleshooting: error codes from Claude's code execution tool**

*Symptom:* a Claude API response contains a code execution tool result whose `content` has an `error_code` instead of output. For the Bash sub-tool, that inner object has the type `bash_code_execution_tool_result_error` and sits inside a `bash_code_execution_tool_result` block.

*Codes that either sub-tool can return* (`bash_code_execution` for shell commands, `text_editor_code_execution` for files):

- `unavailable` means the tool is temporarily out of service.
- `execution_time_exceeded` means the call ran longer than the maximum execution time.
- `invalid_tool_input` means the parameters given to the tool were invalid.
- `too_many_requests` means the rate limit for tool usage was exceeded.

*Codes tied to one sub-tool:*

- `output_file_too_large` comes from bash when a command's output goes over the maximum size.
- `file_not_found` comes from the text editor when a view or edit targets a file that doesn't exist.

*If the problem is time:* any tool call that overruns the maximum ends in `execution_time_exceeded`. With programmatic tool calling, where code in the sandbox calls tools, a further limit applies: each REPL cell gets 90 seconds of wall-clock time. Programmatic tool calling arrives with `code_execution_20260120` and isn't available on Claude Haiku 4.5.

*If the request names an old container:* a container that has expired is not brought back. Requests that reference it return an error. Remove the `container` parameter and send the request again, and you receive a new container.